**Four topics that surround an MCP tunnel in Claude Enterprise**

Setting up OAuth sign-in is one task in running an MCP tunnel, the Claude Enterprise feature through which Claude reaches an MCP server on a tunnel hostname such as `docs.abc123.tunnel.anthropic.com`. Four reference topics describe the tunnel itself, and each one answers a different kind of question.

*Configuration* is about what an operator sets. A tunnel is set up with Helm or with Docker Compose, and it is configured through proxy settings and chart values. OAuth setup depends on this topic, because it requires a running tunnel with a configuration that you can edit and a route to the MCP server.

*Network requirements* is about connectivity. Its subjects are hostnames, ports, and forward proxy settings, so a network engineer who asks "which hosts and ports are involved?" belongs here.

*Limits and credentials* is about bounds. Tunnels have limits, among them credential lifetimes and maximums. A question that begins with "how long does it last?" or "how many can we have?" falls under this heading.

*Security model* is about scope of protection. It separates what a tunnel protects from what remains, so it has two halves, and a reader needs both to understand a deployment.

Sorting a question before looking for its answer is usually quick. "Which chart value do I change?" is configuration. "We have a forward proxy; what settings apply?" is a network requirement. "When does this credential stop working?" concerns limits and credentials. "What does the tunnel leave uncovered?" is the second half of the security model.